Sofia, a technical writer, finds a Claude Code menu confusing and has an idea for improving it. She has been collecting such thoughts in a text file because she does not know where to send them.

The `/feedback [report]` command sends product feedback about Claude Code:

```
/feedback The permissions menu wording confused me
```

It opens the same dialog as `/bug` and follows the same rules. She chooses how much session history to include and confirms on a consent screen before anything is sent. Signed in to Anthropic on a first-party connection, the report goes to Anthropic. On a third-party provider, or without Anthropic credentials, Claude Code writes it to a local archive under `~/.claude/feedback-bundles/` that she forwards herself. Run while Claude is responding, the dialog opens immediately; before v2.1.232 it was queued until the turn finished.